**Q: If my first `fallbacks` entry sets `thinking` and `max_tokens`, does the second entry pick those up? And is `max_tokens` a cap on the whole response?**

Attempts in the Claude API's server-side fallback beta are independent of one another. Each is built from the original request plus that attempt's own entry, so nothing set on entry one reaches entry two. If you want the same override on both, write it on both. Fields such as `messages`, `system`, `tools` and `tool_choice` pass to every attempt unchanged.

As for `max_tokens`, it bounds only the output of the attempt it belongs to. In a stream where one model produces text before a refusal and another takes over, the combined output can exceed that number.